**What comes back after I delete a Skill?**

*I'm fairly new to APIs. When I delete a Skill with the Claude API, do I just get an empty reply, or is there something in the body I can read?*

There is a body to read. The Claude API's Delete Skill endpoint (`DELETE /v1/skills/{skill_id}`) returns a `DeletedSkill` object with three fields:

- `type` is the deleted object type. For Skills its value is always `"skill_deleted"`.
- `skill_id` is a string with the ID of the Skill that was deleted.
- `id` is a string with the same value as `skill_id`. It is deprecated, so read `skill_id` in your code.

Together, `type` and `skill_id` tell you that the deleted object was a Skill and which Skill it was.